A team lead at a travel agency collects staff complaints about an AI model. It described an old baggage rule as current. It knew Paris in depth but little about a small island. It assumed every traveler was a vacationing couple. It couldn't say where a claim came from.

Claude Academy's AI Capabilities and Limitations course names these as the four characteristic knowledge failures:

- Staleness: knowledge is frozen at the knowledge cutoff, so it can be out of date.
- Uneven coverage: some topics are well stocked and others thin.
- Inherited bias in what counts as "default" or "normal."
- Source amnesia: the inability to attribute where knowledge came from.

She can label each complaint with one of these names, then decide for each task whether staff can lean on the model or should supply context, documents or search.